Crop-price forecasts for a farming cooperative come from a Go service in which Claude both searches the web and runs calculations. Its response parser knows a single kind of calculation result, so any other kind would be skipped silently.

The Anthropic Go SDK delivers code execution output in either of two block types. The non-beta `CodeExecutionTool20260521Param` returns `BashCodeExecutionToolResultBlock`. A `CodeExecutionToolResultBlock` can arrive instead when another tool in the same request lists code execution in its `AllowedCallers`, which `web_search_20260209` and later versions do by default. A request that combines those tools needs a case for each type:

```go
for _, block := range response.Content {
    switch b := block.AsAny().(type) {
    case anthropic.BashCodeExecutionToolResultBlock:
        if b.Content.Type == "bash_code_execution_result" {
            fmt.Println(b.Content.Stdout)
        }
    case anthropic.CodeExecutionToolResultBlock:
        if b.Content.Type == "code_execution_result" {
            fmt.Println(b.Content.Stdout)
        }
    }
}
```